Six tools make up one finance-oriented entry in the Claude marketplace. Organizations, projects and sources each give their name to a listing tool: `list_organizations`, `list_projects` and `list_sources`. Two more tools are named `ask_project` and `ask_sources`, and the sixth is `ping`. This set belongs to the Hebbia MCP server, which the marketplace listing presents as a way to bring Hebbia's institutional intelligence into Claude.